A salesperson who wants to use Salesforce data while talking with Claude in chat, or while working in Claude Cowork on web or desktop, is in a place that Salesforce's plugin currently supports. Those are the surfaces where Salesforce in Claude runs at present. The plugin is a beta offering for paid Claude plans, limited to organizations that have Salesforce's approval from its beta sign-up.